**Q: Hi! I'm organizing a club dinner and there's already a web page with all the details. Could the Form Creator plugin turn that into an RSVP form, or do I need to type everything out myself?**

A web page works as a starting point. In Form Creator, the Claude marketplace plugin for Jotform, the `create-form` skill builds a new form from a description, an uploaded file or a web page. RSVP forms are among the kinds its description names, along with surveys, registration, feedback and order forms, and quizzes. If the club already has a form from an earlier event, `create-form` can also copy or import an existing form instead of starting from nothing. Connect your Jotform account to the plugin so it can work with forms you have access to.